**Q: I've been tracing how a quote gets built in Claude for Manufacturing. What does `quote-build` take in during Chain 1, and where does it come from?**

In Chain 1, `quote-build` consumes two handoff contracts, the files that define the data one skill emits and another reads. The first is `intake-form.md`, emitted by `customer-inquiry-intake`. The second is `geometry-estimate.md`, emitted by the design step of `rfq-to-quote` or by an estimator working by hand.

The geometry estimate, dated 2026-10-13, was the plugin's seventh contract. It was also the first one emitted by a chain skill rather than an atomic skill, because the design step that produces the estimate belongs to Chain 1 itself.